**Can I assume a minor update of the Anthropic C# SDK never breaks anything?**

*Our team auto-accepts minor bumps of the `Anthropic` NuGet package. SemVer promises those are always compatible, right?*

That assumption is a little too strong for this package. The Anthropic C# SDK generally follows SemVer (Semantic Versioning 2.0.0), the convention in which breaking changes arrive with a new major number. The word "generally" matters: certain backward-incompatible changes may ship in a minor version instead. Two kinds qualify. The first is a change to library internals that are technically public but were never intended or documented for external use. The second is a change that isn't expected to affect the vast majority of users in practice. Build and run your tests before merging an automatic minor bump.